A platform engineer maintains the shared HTTP wrapper her team uses for Claude Managed Agents on Amazon Bedrock. A colleague wants to put away a finished thread of a session, and she has to decide which Anthropic headers the wrapper should attach to that request.

The beta Archive Session Thread endpoint on Amazon Bedrock, `POST /anthropic/v1/sessions/{session_id}/threads/{thread_id}/archive`, accepts two headers, and both are optional. `anthropic-version` is a string. `anthropic-beta` is an array of beta names. The endpoint's curl example sends these values:

```bash
-H 'anthropic-version: 2026-10-21' \
-H 'anthropic-beta: managed-agents-2026-04-01'
```

To match that example, she sets `2026-10-21` as the version and `managed-agents-2026-04-01` as the beta name. In her wrapper's types, the version field holds one string and the beta field holds a list.